Marcus administers the AWS account for a logistics startup. A developer messages him: she is building a daily job that lets Claude look at production errors, and she asks what he needs to grant. Marcus wants to know what the job touches in AWS.

The job is an automated debugging workflow, a GitHub Action that delegates debugging to Claude. Its log analysis step uses the AWS CLI to fetch CloudWatch logs from the last 24 hours, in effect asking which errors have occurred in that period. Claude then works from those logs to identify unique errors and attempt fixes. Because the logs come from CloudWatch, Marcus must configure appropriate AWS permissions for CloudWatch access. A separate requirement sits on the GitHub side: the workflow needs repository write permissions to create pull requests with the fixes.